A novel-drafting tool on the Claude API swaps old chapter discussions for one short recap message, leaving the latest exchanges as they were. The writer's conversation looks coherent, yet the reasoning attached to those latest exchanges fails verification.

Preserved thinking accepts a replayed `thinking` block only when the conversation before it is unchanged. Replacing older turns in place with a shorter summary, tail intact, is the break `compaction_summary`, kind `blocks_replaced`. The `prefix_diff.py` diff script prints `messages[i..j] replaced by 1 message(s)`.

Several fixes are available. The developer can give up the tail's thinking by stripping it as a recorded decision, or by sending `drop_block`, the `prefix_mismatch_behavior` mode that drops failing blocks. He can move to simple compaction, which replays nothing older than the summary. Under the `compact-2026-09-04` beta, he can use on-demand compaction, behind which the retained turns' thinking verifies.